Nine year columns run across each revenue and expense template: 2021A through 2024A for the historical period, then 2025E through 2029E for the projections. The letter after the year tells a reader which kind of figure sits below it, with "A" on the four historical years and "E" on the five projected ones. This layout comes from Task 2, the Excel financial modeling workflow of the initiating-coverage skill in the equity-research plugin of Anthropic's financial-services repository.